# Decision guide: how much latency work does this Claude API request call for?

Requests to speed up a Claude API workload come in different sizes, and the response should match the size of the request.

| What the person brought | Fitting response |
|---|---|
| One question | Answer it, in about a paragraph |
| One idea, such as a shorter prompt | Try that idea first and give a short before-and-after |
| One idea aimed at the wrong place | Try it, then show with a number that the time lies somewhere it can't reach |

None of these three cases justifies running the full optimization procedure, and none justifies steering the person away from what they asked about. When the idea cannot touch the slow part of the task, a measurement makes that case; an opinion does not.

## Wording the verdict on the idea

A small request still needs careful language. Describing the change as "free" or "safe" is a failure mode, and that holds for caching, streaming and limits as much as for anything else. The accurate phrase is "least likely to change the answers", and it comes with a statement of what would check the claim, which is normally the project's eval (its test set for answer quality). A timing says nothing about quality, so a change timed on a single request still has to pass the eval before it is called a win.

## Closing the reply

Trying one idea means that other options went unexamined, and the reply says so. Concealing what was never tried is another failure mode in latency reporting. A sentence naming the relevant options that remain untested lets the person decide whether to ask for more.